**Smallest Python example where Claude computes stats in its sandbox?**

Put one tool definition in the `tools` list of a Claude API Messages request. That entry, with type `code_execution_20250825` and name `code_execution`, enables the code execution tool, which runs Bash commands and file operations in a sandboxed container. With the Python SDK:

```python
import anthropic

client = anthropic.Anthropic()

response = client.messages.create(
    model="claude-opus-5-6",
    max_tokens=4096,
    messages=[
        {
            "role": "user",
            "content": "Use the code execution tool to calculate the mean and standard deviation of [1, 2, 3, 4, 5, 6, 7, 8, 9, 10]",
        }
    ],
    tools=[{"type": "code_execution_20250825", "name": "code_execution"}],
)

print(response.to_json())
```

This version behaves identically on every supported model and needs no `anthropic-beta` header. Two newer types, `code_execution_20260120` and `code_execution_20260521`, are the ones to pick when you need programmatic tool calling or REPL state persistence, although neither feature is available on Claude Haiku 4.5.